**Can the Smartling plugin for Claude change translation jobs, or only show their status?**

It can do both. The Smartling MCP server lets users create translation jobs as well as monitor and manage them. Its listing in the Claude plugin marketplace spells out what that management covers: adding content to a job, removing content from it, authorizing work and reviewing a job's history. A project manager could therefore create a job, add content, authorize the work and later check its status, all from the AI assistant.